A subdomain, the tunnel's own domain and a path make up the URL where Claude reaches an MCP server behind an Anthropic MCP tunnel: `https://<subdomain>.<your-tunnel-domain>/<path>`. No public port has a listener. The address works for the routed server while the container stack is up, and that stack is what the mcp-tunnels plugin builds on the user's host.